**As an admin, how do I take away Claude Code's bypass-permissions mode and rein in the permission rules developers add themselves?**

Two managed settings keys handle this, and they sit at different levels of the JSON:

```json
{
  "permissions": {
    "disableBypassPermissionsMode": "disable"
  },
  "allowManagedPermissionRulesOnly": true
}
```

`disableBypassPermissionsMode` belongs inside the `permissions` object, with the string value `"disable"`. It removes the bypass-permissions mode from every session.

`allowManagedPermissionRulesOnly` is a top-level key, outside `permissions`. Set to `true`, it limits which permission rules from developers' user, project, and local settings apply.

Deploy both in `managed-settings.json`, or deliver identical JSON by MDM or server-managed settings.